**Q: Should my retry logic resend to Fable 5.1 when the Claude API says data retention must be enabled? The same body passed our schema checks.**

No. A 400 `invalid_request_error` is not retryable, and this one isn't about the body. Fable 5, 5.1 and 5.2 and Mythos 5, 5.1 and 5.2 require 30 days of data retention. If the organization or workspace keeps data for less than that, including zero data retention (ZDR), all requests to these models fail with "In order to access this model, your organization or workspace must have data retention enabled." A perfectly valid payload gets the same answer, so look at the retention configuration before you debug any JSON. ZDR with these models is possible only if Anthropic expressly authorizes it.